**Q: My diff of consecutive Claude API requests is clean. That proves our replayed thinking blocks are still valid, right?**

It doesn't. On models with preserved thinking, such as Claude Fable 5.2, the API checks each replayed `thinking` block against the conversation that produced it, and its response is the only ground truth about the result. A client-side diff errs in both directions. It can miss edits it has no view of, like media bytes that changed behind a URL or a change in a part of the request your capture left out. It can also flag differences that the API tolerates. Use the diff to locate candidates, then confirm them by replaying a test slice with `prefix_mismatch_behavior` set to `drop_block` under the beta header `thinking-binding-controls-2026-08-01`.